**I'm building a "customer call prep" Skill in Claude, and I assumed I'd have to paste every customer profile into the Skill itself. Is there a better way?**

The profiles can stay outside the Skill. A Claude Skill, which is a folder of instructions, scripts and resources for a specialized task, can reference knowledge stored in a Claude project. Upload the customer profiles to the project's knowledge base, and your "customer call prep" Skill might pull from them when Claude prepares you for a call. The Skill then describes the preparation steps, while the project holds the information about each customer. Skills need Code execution and file creation enabled; on Team and Enterprise plans, an organization Owner controls that setting.